# Troubleshooting: a Claude Code sandbox domain entry doesn't behave as expected

These entries cover `sandbox.network.allowedDomains`, which pre-allows hosts for sandboxed commands in Claude Code, and `sandbox.network.deniedDomains`, which blocks them. Both lists use the same syntax.

**`bitbucket.org` is allowed, yet `ssh.bitbucket.org` isn't treated as pre-allowed.** An entry with no wildcard matches its exact host only, and Bitbucket Cloud's SSH host is a different name. List the domain and a wildcard side by side, following the pattern `example.com` plus `*.example.com`.

**`bitbucket.org` is denied, yet `ssh.bitbucket.org` isn't blocked.** The exact-host rule applies to the deny list too. Put both forms in it:

```json
{
  "sandbox": {
    "network": {
      "deniedDomains": ["bitbucket.org", "*.bitbucket.org"]
    }
  }
}
```

**An entry such as `example.*` has no effect.** A `*` at the end of a name, or in the middle of one, matches nothing. The form that works is `*.example.com`, which matches subdomains.

**A denied entry ends in a dot.** The trailing dot marks a fully qualified domain name and needs no correction. A `deniedDomains` entry of `example.com.` blocks the same connections as `example.com`.

**An IPv6 address needs to be listed.** Wrap the literal in brackets. In `allowedDomains`, `"[::1]"` allows every port on that address and `"[::1]:443"` allows only port 443.

**`claude doctor` flags the lists.** If it reports `Sandbox network domain entries have unreliable spellings`, it also prints a fix. Apply that fix.